**Which chart does `/build-dashboard` pick for which kind of data? I'm new to this and never know when a doughnut chart is OK.**

The `/build-dashboard` skill in Anthropic's Data Analyst plugin (anthropics/knowledge-work-plugins) uses the Chart.js library for every chart and lists five common patterns:

- **Line chart**: time series trends.
- **Bar chart**: category comparisons.
- **Doughnut chart**: composition, when there are fewer than 6 categories.
- **Stacked bar**: composition over time.
- **Mixed (bar + line)**: volume with a rate overlay.

By that guide, a doughnut fits when you are showing how a whole divides into five or fewer categories. If you want to see how that division changes over time, the matching pattern is the stacked bar.